**Q: Signing up for Claude Console, don't have the company's VAT ID on me. Do I have to stop and find it?**

No. The tax or VAT ID field that appears during Claude Console organization sign-up is optional. It shows up after you enter an address that is eligible for tax purposes, but it isn't a required entry. Once you have the number, you can add it to the existing organization: log in to your API Console account, go to the Organization page at platform.claude.com/settings/organization, enter the tax or VAT ID, and click "Save changes".